**Q: C++/CLI wrapper for a native SDK: which project properties?**

The Zoom plugin's UI Integration Guide for Zoom Video SDK Windows sets five values. Two go under Configuration Properties → General: Common Language Runtime Support is `/clr`, and .NET Target Framework is v4.8. The other three point the project at the native SDK: its include folder, its lib folder and its `.lib` file. Replace the placeholders with your own paths and library name.

```
Configuration Properties → General:
- Common Language Runtime Support: /clr
- .NET Target Framework: v4.8

C/C++ → General:
- Additional Include Directories: path\to\native\sdk\include

Linker → General:
- Additional Library Directories: path\to\native\sdk\lib

Linker → Input:
- Additional Dependencies: native_sdk.lib
```